**Which results mean "revert"?**

*Eval hill-climbing, Claude app, train/test split. Short list please: when does a change get backed out?*

Two outcomes trigger a revert. Train is the set of cases the analyzer (the subagent that reads failures) looks at, and test is the set you hold out for scoring.

1. Train rose and test didn't. The change overfit to the cases the analyzer read, so revert it and try a different angle in the next round.
2. The round regressed on train too. Revert it.

Do the revert before the next round starts. If you leave a bad change in place, the following round's edit gets stacked on top of it.